**Q: How do I create an agent through the Claude API? I tried a POST and I'm not sure I have the right path or headers.**

Use the Create Agent endpoint, which belongs to the Managed Agents beta of the Claude API. Send `POST https://api.anthropic.com/v1/agents` with a JSON body that describes the agent. The endpoint is in beta, so every request must carry `managed-agents-2026-04-01` in the `anthropic-beta` header.

```bash
curl https://api.anthropic.com/v1/agents \
    -H 'Content-Type: application/json' \
    -H 'anthropic-version: 2026-10-21' \
    -H 'anthropic-beta: managed-agents-2026-04-01' \
    -H "Authorization: Bearer $ANTHROPIC_API_KEY" \
    -d '{
          "model": "claude-opus-5-5",
          "name": "My First Agent",
          "tools": [{"type": "agent_toolset_20260401"}]
        }'
```

A successful call returns status 200 and the new agent object.